The headcount tile on a toy manufacturer's intranet says the design team in Claude Enterprise has 43 people, yet the design director counts far more. The tile's code requests 50 entries, sees fewer come back and assumes it has everybody.

A short page does not mark the end of a group's member list in the Claude Enterprise Admin API. `GET /v1/organizations/rbac_groups/{rbac_group_id}/members` returns only people who are current members of the enterprise's organizations. Anyone else is dropped from the results, so a page may hold fewer than `limit` entries even though further results are waiting.

The response's `has_more` field is the signal to trust; it appears beside `data` and `next_page`. The tile should keep fetching while `has_more` is `true` and total its count only once the value is `false`. The request needs an Enterprise Admin API key with `read:rbac_groups`.